**Q: I wrote a custom `spawnClaudeCodeProcess` that relays Claude Code's output through my own transport. Since upgrading, the final message sometimes vanishes. Ideas?**

Check for a missing trailing newline. Version 0.3.347 of the Claude Agent SDK for TypeScript changed the SDK to ignore a last line of Claude Code's output that has no newline. If your relay trims output, or joins lines with newlines only between them, the last line arrives unterminated and is ignored.

A custom `spawnClaudeCodeProcess` must end every line with a newline, including the final one. Look for any trimming step in your transport and make sure the terminator survives it.